Commits that exist on your laptop but not on GitHub won't reach Claude in the cloud if the repository has the Claude GitHub App installed. The cause is how a terminal-started cloud session in Claude Code (`claude --cloud`) obtains code: its VM clones the current directory's GitHub remote at the branch you're on and ignores the local checkout. Pushing before you start the session closes the gap. Behavior differs for a repository without a git remote or without the Claude GitHub App, where Claude Code uploads the local repository in place of cloning.